**Reaching non-finance department heads through Slack**

Heads of sales, engineering, marketing and other non-finance departments were the intended next users of one accounting AI tool, to be reached through integrations with platforms like Slack. A conversational interface is what made the idea possible. Anthropic's case study presented this as a roadmap plan of Campfire, the accounting software provider, for Ember AI, its chat interface powered by Claude.